**Q: If I run `claude -p` in a repo I never trusted, its hooks can't run, right? That's the whole point of workspace trust.**

That belief is mistaken. Claude Code uses several parts of a repository's configuration before the folder is trusted: hooks defined in settings files, the `env` block, helper commands such as `apiKeyHelper`, and a project skill's hooks and `allowed-tools`. This applies in a `claude -p` or SDK session in a never-trusted folder. It also applies in an interactive terminal session where you trusted only a parent folder, meaning you started outside a git repository in a subfolder of the trusted folder. Hooks and `apiKeyHelper` run commands on your computer, so before you use `claude -p` in a repository you didn't write, decide what it may run on your machine.